To find a public company's historical numbers, the place to look is Item 8, Financial Statements and Supplementary Data, in the latest 10-K annual report downloaded from SEC EDGAR. No such lookup is needed when the historicals were extracted earlier, since the whole step is then bypassed. This is how Step 1 of Task 2 (Financial Modeling) begins in the initiating-coverage skill of the anthropics/financial-services repository.